The **Email recipients** field under **Organization limit**, on the Claude Console's spend limits page, is the broader way to meet a prerequisite on Claude Platform on AWS: every monthly spend limit requires at least one email recipient, added before the limit is set. An address in this field covers both organization limits and workspace limits. For a workspace limit alone, a recipient under **Workspace limits** is enough. Claude Platform on AWS doesn't offer role-based recipients such as all admins.